**I assumed I always have to create a tunnel in the Claude Console before running the Helm chart. Is that right?**

Only manual provisioning has to start from a Console-created tunnel. With programmatic access (Workload Identity Federation), the Anthropic Helm chart for MCP tunnels, a research preview on Claude Platform, can create one for you. Leave the ID blank in `values.yaml` (chart 2.1.0):

```yaml
tunnel:
  id: ""
```

The chart's setup component, which runs during install, then creates the tunnel in the workspace your federation rule targets. That is the organization's default workspace unless you set `api.wif.workspaceId`. It saves the new tunnel's ID and domain in the `mcp-tunnel` Secret. To attach to an existing tunnel, put its `tnl_...` ID in `tunnel.id`.